Suppose a moderation rule should apply only to ads placed in New Jersey. In the Claude Cookbook's content moderation guide ("Content policy enforcement with Claude"), the state is a placement context key and not a field extracted from the content. Testing it inside the violation condition, `when`, fails validation as an unknown field. The test belongs in the rule's optional `scope`, alongside the `id`, `action` and `when` that make up a rule. This synthetic example, with some keys omitted, shows the correct placement:

```json
{
  "id": "custom_signup_bonus_over_1000_nj_block",
  "action": "block",
  "scope": {"field": "state", "op": "eq", "value": "NJ"},
  "when": {"field": "signup_bonus_over_1000", "op": "eq", "value": true}
}
```